An infrastructure engineer maintains several Linux hosts and worries that one of them might start an agent's sandbox with no file restrictions, without anyone noticing. The hosts run Claude Managed Agents sessions with the NVIDIA OpenShell demo from anthropics/claude-quickstarts.

The setting that decides this is the `landlock` part of `policy.yaml`. Landlock is the Linux kernel feature that enforces the paths listed under `filesystem_policy`, the list of what a sandboxed process can open. With `hard_requirement`, a sandbox does not start if the kernel cannot enforce those paths. OpenShell's default, `best_effort`, starts the sandbox without them.

For a host that refuses to run rather than run unconfined, she needs `hard_requirement` in the policy. If she leaves the setting at its default, a kernel unable to enforce the paths still gets a running sandbox.